A platform administrator gives each developer a personal subdomain for the MCP Inspector, such as `ana.example.com` and `raj.example.com`, all through a proxy that rewrites the `Host` header. He tried `*.example.com` and then `https://example.com:8443` as extra accepted hostnames, and each produced a warning while the `403` responses continued.

`MCP_INSPECTOR_ALLOWED_HOSTS` lists the extra hostnames that the MCP Inspector web backend accepts in `Host`. An entry containing a scheme, port, path, wildcard or whitespace is dropped with a warning, which ruled out both of his attempts.

The syntax for a whole domain is a leading dot. `.example.com` admits `example.com` and its subdomains:

```bash
MCP_INSPECTOR_ALLOWED_HOSTS=".example.com" mcp-inspector --web
```

He doesn't need to mention `8443` anywhere, because the port is not compared.